Grace, a policy analyst, has a short address and a long address that both reach the same agency mailbox. One morning she types the short one when signing in to Claude for Government, then worries that she has just made a duplicate account.

She hasn't. At single sign-on, Claude for Government identifies a person from what the agency's identity provider returns, and the address typed on the sign-in page does not decide it. Typing an alias therefore creates no second account.

The outcome differs if Grace also holds a separate identity in the identity provider with its own email address. That identity gets an account of its own when the tenant's routing rules, the rules that place people in organizations, place it.